**From 20 candidates to 3 documents**

Twenty documents come out of the vector database and three are kept: those are the default counts when Claude reranks search results in the Claude Cookbook guide on retrieval augmented generation (July 2, 2024). The search step and the reranking step each take one line of Python:

```python
initial_results = db.search(query, k=initial_k)  # initial_k defaults to 20
reranked_results = rerank_results(query, initial_results, k=k)  # k defaults to 3
```

Both counts are configurable. The function containing these lines is `retrieve_advanced(query, db, k=3, initial_k=20)`, where `db` is the guide's `SummaryIndexedVectorDB`. Callers receive two values, the reranked list and a freshly built context string.